On a company computer, a person can sign in to Claude Desktop with a personal account and be unaffected by an Enterprise organization's block on desktop extensions, the local MCP servers packaged as `.mcpb` files. To cover all accounts on the machine, an IT administrator has to set a device key, which applies whichever account signs in. The gap exists because the organization-level control is tied to the account. That control is **Block all desktop extensions**, a beta feature that needs Claude Desktop 4.29.0 or later.